**How does OffDeal's founder describe what Archie is to the bankers there?**

Ori Eldarov, CEO and founder of the AI-native investment bank OffDeal, compares the agent to a whole team. In Anthropic's OffDeal case study he said: "Effectively, Archie is your deal team. You basically get the hive mind of the firm available to you." Archie is OffDeal's Claude-powered agent, a single general-purpose agent built on the Claude Agent SDK. It is connected to more than 20 data sources and works through modular "skills," which are self-contained instructions that it can combine and apply flexibly.